**Surely thinking titles are an Opus-only perk? We mostly run Haiku and Sonnet on the Claude API.**

They aren't limited to Opus. Thinking titles, the beta status lines that stream while Claude thinks, work on Claude 4 and later models, with adaptive thinking or extended thinking. Your families are covered by Claude Haiku 5.5 (`claude-haiku-5-5`), Claude Sonnet 5.6 (`claude-sonnet-5-6`), and the older `claude-haiku-4-5-20251001` and `claude-sonnet-4-6`.

Other supported models include Claude Opus 5.6 (`claude-opus-5-6`), Claude Fable 5.2 (`claude-fable-5-2`), Claude Mythos 5.2 (`claude-mythos-5-2`), `claude-mythos-preview`, `claude-opus-4-6` and `claude-opus-4-5-20251101`.

With adaptive thinking, the Messages API setting is `thinking={"type": "adaptive", "display": "titles"}`. Stream the request and send the `thinking-display-titles-2026-12-01` beta.